"Are we allowed to put patient scans' written findings through this?" A radiology reporting startup hears that question whenever someone proposes a new Claude API capability, and the usual answer comes from whoever remembers last quarter's meeting.

For HIPAA-ready use of the Claude API, the signed Business Associate Agreement (BAA) is the official source of truth for which features are covered, whether it was accepted in the Claude Console or negotiated with sales. Before protected health information (PHI) goes through a feature, the team checks the BAA along with:

* The HIPAA Implementation Guide (https://trust.anthropic.com/resources), which shows covered features and gives detailed configuration and compliance requirements.
* The feature eligibility table in Anthropic's data retention documentation, which marks whether each listed feature is eligible for HIPAA readiness.
* The PHI handling guidelines, for features that restrict where PHI can appear, such as JSON schemas in structured outputs.